Noor runs product for a small startup whose app exists only in English, and the help docs need to reach users in other languages too. Her team already keeps its projects in General Translation, an AI localization platform for software teams, and she would like to handle that work while chatting with Claude.

The General Translation connector, listed on the Claude marketplace, covers this. It lets Claude work with her General Translation projects directly from a conversation, to translate and localize an app, docs and files. Its listed jobs include uploading content, running translations, managing glossaries and publishing to the CDN. Noor adds it with the "Add to Claude" button on the listing, signs in with her General Translation account, and approves the access Claude gets.